**Adoption checklist for async tools in Claude Managed Agents**

Work through these checks before committing to async tools, the feature that lets an agent keep working and replying while its tool calls run.

**1. Who runs the tool loop?** If your own code runs it, the matching feature is async tools on the Messages API, and this checklist doesn't apply.

**2. Are any calls slow?** An agent whose tool calls are all short is simpler to run in a session without async tools.

**3. Is the platform covered?** The feature has beta status on three platforms: the Claude API, Claude Platform on AWS, and Claude Models on Google Cloud (Anthropic managed). Requests require the beta header `managed-agents-2026-04-01`.

**4. Is the model supported?**

| Family | Model IDs |
| --- | --- |
| Claude Fable | `claude-fable-5-2`, `claude-fable-5-1`, `claude-fable-5` |
| Claude Mythos | `claude-mythos-5-2`, `claude-mythos-5-1`, `claude-mythos-5` |
| Claude Opus | `claude-opus-5-6`, `claude-opus-5-5`, `claude-opus-5`, `claude-opus-4-8` |
| Claude Sonnet | `claude-sonnet-5-6`, `claude-sonnet-5-5`, `claude-sonnet-5` |
| Claude Haiku | `claude-haiku-5-5` |

All fourteen models are listed for the Claude API and for Claude Models on Google Cloud (Anthropic managed). Claude Platform on AWS lists every row except Claude Mythos.

**5. Is the data handling understood?** Async tools in Managed Agents are not eligible for zero data retention (ZDR). The one exception is self-hosted Managed Agents under Legacy ZDR. A session is a stateful resource, so its transcript remains until you delete it.